`ant auth status` tells you which credential source the Anthropic CLI (`ant`) selected and which profile won, a profile being the stored settings and tokens of a login. Reporting is all the command does. Its exit code is not a health check, so a script should not branch on it to decide whether authentication to the Claude API works.

```sh
ant auth status
```